**Q: How can I tell whether Claude is really using the skill I made from my project? I was going to test it inside the project itself.**

Test it outside the project instead. In Claude Desktop connected to Claude for Government, start a new conversation outside the project and send one of the test requests that Claude suggested when it wrote the skill.

Then look at the steps of the reply for the skill's name. If the steps are collapsed, expand them. Seeing the name there is the sign you're after.

When the name doesn't appear, the description is the thing to change. Make the skill's description more specific, then try again.